**One agent automates a desktop spreadsheet app, another a web dashboard. Same display size for both?**

*Both run on Claude's computer use tool, and I'd love some concrete numbers.*

The recommended sizes differ by workload:

| Workload | Display resolution |
| --- | --- |
| General desktop tasks | 1024x768 or 1280x720 |
| Web applications | 1280x800 or 1366x768 |

Give the spreadsheet agent a size from the first row and the dashboard agent one from the second. Try to stay at or below 1920x1080 in both cases, since larger displays bring performance issues. If you do run a higher resolution, make sure the coordinates Claude returns are scaled accurately to the real screen before you act on them.